After saving a change on the Config page of Claude for Government, an administrator does not need to send it out to members. If the setting controls the admin portal, it is already in force. If it controls one of the Claude applications, each member's application picks up the new value on its own, at its next configuration refresh, and most such changes then take effect at an application restart.